When the vendor contract to be marked up already sits in Google Drive, it can be picked from inside the Claude chat. The control for this is the (+) button in the chat bar, which lets the user browse their Drive files and choose the agreement they want redlined. One thing comes first: the Google Drive integration has to be enabled in Claude before browsing for the file.